Claude may still reach `api.example.com` from one Slack channel after an administrator has blocked that host for the whole workspace. One explanation is a Bundle attached to that channel which allows the host. Its match is found first, so the workspace's block is never reached. The behavior comes from the order of precedence that Claude Tag's Agent Proxy uses in environments hosted by Anthropic, where narrower levels precede wider ones. Claude Enterprise organizations manage the domain entries involved through the beta Claude Tag API.